**Where can I run Claude Sonnet 5.5?**

*We have teams on AWS, Google Cloud, and Microsoft, and I assumed the newest Sonnet was only on Anthropic's own API. What's the model ID, and who can use it?*

It isn't limited to Anthropic's API. Claude Sonnet 5.5 launched on September 28, 2026, with the model ID `claude-sonnet-5-5`, and it's available on five platforms:

- the Claude API
- Claude in Amazon Bedrock
- Claude Platform on AWS
- Claude Models on Google Cloud (Google managed)
- Claude in Microsoft Foundry

That covers all three of your clouds, with two routes for the AWS team.